**Q: Experienced web dev, first Zoom App. It loads in a browser but not inside Zoom, cookies don't persist, and I get CORS errors. Which settings are wrong?**

The Zoom plugin's Zoom Apps SDK troubleshooting guide, in Anthropic's knowledge-work-plugins repository, gives a cause for each symptom.

An app that loads in a browser but not in Zoom has wrong CSP (Content Security Policy) headers. Add this directive:

```
frame-ancestors 'self' zoom.us *.zoom.us
```

Cookies that don't persist have the wrong cookie settings. Set these options:

```javascript
sameSite: 'none', secure: true
```

CORS errors come from a backend URL mismatch. Either make sure the frontend fetches from the same origin, or configure CORS.